The participant list in a choir's rehearsal app for Windows must stay current as singers come and go, rename themselves, or take over running the session. The volunteer who maintains the app wants to know which events feed that list and what each one hands over.

In the Zoom Video SDK, these are the user event callbacks of `IZoomVideoSDKDelegate`, the class that receives SDK events. The Zoom plugin for Claude (anthropics/knowledge-work-plugins) gives their Windows signatures. Joining and leaving deliver a helper plus a list of users. A host change delivers a helper and one user. Manager status and name changes deliver only the user, with no helper.

```cpp
void onUserJoin(IZoomVideoSDKUserHelper* helper,
                IVideoSDKVector<IZoomVideoSDKUser*>* userList) override {}
void onUserLeave(IZoomVideoSDKUserHelper* helper,
                 IVideoSDKVector<IZoomVideoSDKUser*>* userList) override {}
void onUserHostChanged(IZoomVideoSDKUserHelper* helper,
                       IZoomVideoSDKUser* user) override {}
void onUserManagerChanged(IZoomVideoSDKUser* user) override {}
void onUserNameChanged(IZoomVideoSDKUser* user) override {}
```